A freelance marketer lets Claude run a lengthy competitor-research task in his browser, then switches to a regular chat and finds that he has far less of his plan's allowance left than usual. He had assumed that browser work was counted separately.

It isn't. Usage limits apply across interfaces, so Claude in Chrome draws on the same plan limits as Claude and Claude Code. It also draws on them faster: browser interactions are more compute-intensive than regular chats, and the extension can be expected to use more of the limit. Long-running workflows, where a task continues for an extended period, may use more of the allocation still. His research task combined both factors, since it was browser work and it ran for a long time.